A developer at a tutoring company has lessons running in Zoom and wants live captions, lesson summaries and eventually a study helper. She needs working patterns for feeding what is said in a call into AI services.

The partner-built Zoom plugin for Claude, in the GitHub repository anthropics/knowledge-work-plugins, has an example file for this in its RTMS skill: `partner-built/zoom-plugin/skills/rtms/examples/ai-integration.md`. RTMS is the Zoom interface whose client, from `@zoom/rtms`, hands audio and transcript data to callbacks. The file, titled "AI Integration Patterns", shows how to integrate RTMS with AI services for transcription, analysis and meeting assistants. Its transcription examples use Deepgram, AssemblyAI and a local Whisper model, and its summarization example uses OpenAI. The examples work with meetings, webinars and Video SDK sessions, so her code is not tied to a single kind of Zoom call.